Because Claude's working directory is the user's project, the graphing skill in the claude-tag-data-viz plugin (GitHub repository anthropics/claude-tag-plugins) requires an absolute path, never a relative one, when a chart script points to the skill's `scripts/` directory. A script puts that directory on `sys.path` first, replacing the placeholder shown here with the real path, and then imports the kit under the alias `ck`:

```python
sys.path.insert(0, "/path/to/graphing/scripts")
import chartkit as ck
```

This is how the skill has Claude load `chartkit`, its module of charting primitives.